An organization's location does not decide whether this regulation reaches it; what matters is whether it processes personal data of individuals in the EU/EEA. That is the scope the `compliance-check` skill, in the legal plugin of the anthropics/knowledge-work-plugins repository, assigns to the General Data Protection Regulation (GDPR). Under the skill's reading, a processing organization based outside the EU/EEA is covered when the personal data belongs to individuals inside it.